**Q: Hi, first incident for me. The breach was in our Claude Enterprise MCP tunnel and not in the MCP servers themselves, so is there anything to do on the servers?**

Yes, two things. An intruder with the tunnel's connect token and a certificate's private key can read your requests, so the response covers the servers behind the tunnel as well.

**Rotate.** Go through each server that the tunnel routes to and rotate the OAuth tokens and secrets that it issued. An authorization server that the tunnel routes to counts too.

**Review.** Read your MCP servers' logs and look for activity that you don't recognize. Do the same with the tunnel stack logs that the engineer saved before stopping the stack, which are in `~/tunnel-logs.txt` (with another file name for each further install or project).